Confirming that the support agent in Anthropic's agent-sdk-workshop customer-support breakout behaves as intended includes one run that is supposed to go wrong. Reducing the system prompt to "be helpful, resolve tickets quickly" and trying ticket T-1050, the alleged duplicate charge, should expose the failure mode. With the starting prompt left in place, the same ticket should end without a blind refund, and default task T-1047 should turn up the knowledge base workaround before a clean resolution or escalation. These expectations are items on the breakout's validation checklist.